An engineering manager named Dev reads "500 errors in the last hour" in Slack and cannot tell whether that is a crisis or background noise.

Anthropic's claude-tag-oncall plugin addresses this in the checklist for its `incident-investigate` skill. A count must be converted to a rate against the matching denominator, and the denominator must be named. The checklist's illustration: "500 errors" over an hour at 50k rpm is 0.017%.

The ratio alone can mislead too. When the denominator moves, as when clients give up during an outage and send fewer requests, a ratio can fall while absolute failures rise. The numerator, the denominator and the ratio should therefore be quoted together.

Every posted number should also carry its unit, since ms vs s, bytes vs bits, per-second vs per-minute, and percent vs ratio are the pairs the checklist flags.